Logs from a chess-coaching service show an alarm that fires now and then: a reasoning block from `claude-opus-5-6` has arrived with no signature. The developer suspects that a proxy is stripping the field, yet it happens only on responses that stopped partway.

The service uses thinking on the Claude API together with Resumable Messages (beta, header `resumption-2026-10-08`), which lets a turn pause and continue later with a resumption token. A pause can leave a `thinking` block unfinished, and an incomplete `thinking` block has no signature. The signature arrives once the block completes.

Nothing is being stripped, so the alarm should apply only to complete `thinking` blocks. For an incomplete one, the service resumes the turn by sending the token back with `resumption` enabled, and it looks for the signature after the block has completed.